Architectural drawings that agents converted last month still sit in finished sessions at a building-design firm. The firm runs on Google Kubernetes Engine (GKE) and is adding an outbound proxy.

Copy those drawings out first. When you turn on the egress gateway of self-hosted Claude Managed Agents on Kubernetes, sandboxes from before the change can't start their workers, so all of them must go. Removing them permanently deletes the `/workspace` files of every session in the environment, finished ones included.

```bash
kubectl -n cma scale deployment cma-dispatcher --replicas=0
kubectl -n cma delete sandboxwarmpools --all
kubectl -n cma delete sandboxclaims --all
kubectl -n cma delete sandboxes --all   # GKE only
```

Repeat `kubectl -n cma get sandboxes,pods,pvc` until it finds nothing. The later `helm upgrade` for the sandboxes' side starts the dispatcher again. An environment that has run no sessions skips this step.